**Showing strategic alignment on a roadmap**

For planning meetings, executive communication and cases where strategic alignment must be shown, a roadmap can be arranged under 2-3 themes each quarter. A theme stands for a strategic area of investment, for example "Activation improvements" or "Platform extensibility", holds the planned initiatives beneath it, and should map to company or team Objectives and Key Results (OKRs). The reason behind the work then becomes easy to explain, according to the roadmap-update skill in Anthropic's Product Management plugin, which calls this format Quarterly Themes.